Autofix Bot, the Claude marketplace plugin from DeepSource Corp, works as a code review agent. Its listing names three kinds of problems that it detects: security vulnerabilities, code quality issues, and hardcoded secrets. A hardcoded secret is a credential written directly into the code itself.